Tool search, the pattern in which Claude receives a `tool_search` tool and fetches relevant tool definitions on demand, is worth considering at a certain library size. The Claude Cookbook recipe "Tool search with embeddings" (November 24, 2025) points to applications with more than 20 specialized tools where context usage has become a concern. It also suggests the pattern when optimizing cost and latency is a priority for the application.